Bond Futures Basis is a workflow in the Fixed Income & Rates area of the LSEG plugin for Claude. It identifies the cheapest-to-deliver, the bond that costs least to deliver into a futures contract, and computes gross and net basis. It also compares implied repo, the financing rate implied by bond and futures prices, to market repo, and it assesses basis trade opportunities.